**Self-check: five true-or-false statements on testing Linked billing**

These statements cover Linked billing, a Claude API beta in which a customer approves a developer's OAuth app and then pays for requests that name the customer's user profile (the developer's record for that customer).

**1. Your main Claude organization can play the customer in a test.**
False. The test customer is a second organization that you own, so you can check which of the two pays. It has to pay Anthropic directly, by invoiced billing or by credit that can pay for these requests.

**2. Any member of the test organization can approve.**
False. The approver needs the Admin or Billing role there. While the app isn't live, their Claude email address must also be on its **Test users** list.

**3. cURL requests to the Claude API use `ANTHROPIC_AUTH_TOKEN`.**
True. It holds your operator service account's access token. Set it only where cURL runs, because in SDK or CLI environments it takes priority over federation.

**4. One JWT file normally covers both the client assertion and federation.**
False. The assertion authenticates your app to `auth.claude.com`, while the federation JWT is for the operator service account. Their audiences usually differ, so store them in two files.

**5. A linked test organization can be linked to a second profile in the same app.**
False. Within one app, each organization links to only one profile and each profile to only one organization. Selecting an organization already tied to another of your profiles gets the approval refused with `user_profile_already_linked`.